The `description` field is one of the YAML frontmatter entries in `SKILL.md`, the top-level file of a custom Agent Skill uploaded to the Claude API. Three requirements apply to it: the value must be non-empty, it can be at most 1,024 characters long, and it must be free of XML tags. Claude receives this text, together with the Skill's name, as metadata in the system prompt when a Messages API request specifies the Skill.